"Can I just kill the old credential and paste in a new one?" asks the operator of a property management company's maintenance assistant, which reaches internal systems through an MCP tunnel in Claude Enterprise.

For a routine replacement of the tunnel's connect token, the order is the reverse. Each install of the tunnel moves to the new token first, and an Owner revokes the old token last. Revoking early would disconnect any install that still uses it.

Suppose instead that the operator found the token pasted into a shared chat channel. A leak is handled differently: the procedure for responding to a leaked credential applies in place of the replacement steps. This holds for research preview tunnels as well as current ones. The operator's first question should therefore be whether the token is simply due for renewal or has been exposed.